**Operator-only authentication**

Operator-only authentication is the default in Linked billing, part of the Claude Platform OAuth beta. It lets your operator service account bill any linked customer without holding that customer's OAuth access token. The request names the customer's user profile and sets `bill_to: "user_profile"` in `billing_policy`. This way of billing continues to work after the customer's access token has expired.